The Agent SDK Development Plugin's README lists six best practices for Claude Agent SDK applications. Always use the latest SDK version, which `/new-sdk-app` checks for and installs. Run the verifier agent before deploying to production. Keep API keys secure by never committing `.env` files or hardcoding keys. Follow the SDK documentation, whose patterns the verifier agents check against. Create test cases for the agent's functionality. For TypeScript projects, type check regularly with:

```bash
npx tsc --noEmit
```